Two runs on similar inequalities finished very differently for a postdoc in analysis: one wrapped up in few steps and the other went through extra revision passes. He asks what decided that.

In the math-proof plugin's siege skill, one command fixes the shape of the proof tail, the stage after the rounds end:

```
SCRIPT gate DIR
```

SCRIPT stands for the skill's ledger script and DIR for the run directory. Output beginning `CONCLUDE` means the claims ledger holds the headline goal settled and certified by two separate verify queries, so the tail is SHORT. Any other output, normally `REJECT: …`, makes it FULL. A line beginning `ERROR:` decides nothing: the command was malformed (DIR must come first, as an absolute path), so it is corrected and run again. The postdoc can find the answer in state.md, which records "tail: short" or "tail: full" together with the gate's line.